**The `--prompt-suggestions` flag in Claude Code print mode**

`--prompt-suggestions` turns on next-prompt suggestions in Claude Code's print mode (`-p`), which doesn't generate them by default. Pass it together with these arguments:

```text
-p "<prompt>" --output-format stream-json --verbose --prompt-suggestions
```

Claude Code then emits a `prompt_suggestion` message after each turn that generates a suggestion. The generator still skips very short conversations and cold prompt caches, which means a single short `-p` query can produce no such message.